**Same accuracy, bigger bill: dated prompts on a newer Claude model**

Spending more per task with no gain in accuracy is a known outcome of upgrading a Claude model while leaving the prompts untouched. Instructions tuned for an older model cause the newer one to over-work. Evidence comes from a support-desk evaluation run by Anthropic, where unaudited prompts raised the cost per ticket noticeably and left accuracy flat. Once audited, the prompts cost less, and one of the migrations saw accuracy improve as well. The step that addresses this is a prompt audit.